**Keeping user-defined MCP servers out without listing managed ones**

An administrator can stop Code sessions in Claude Desktop on 3P from loading MCP servers that users define on Claude Code's side, even if `managedMcpServers` lists no server. The mechanism is a managed policy giving Claude Code's `strictPluginOnlyCustomization` the value `["mcp"]`. To produce it, include `"mcp"` in the list of the Claude Desktop key of the same name, `strictPluginOnlyCustomization`. Every device should be on 19.56994.0 or later beforehand, as older versions may switch off other settings.